**What a ReAct agent sends to a document retrieval tool**

One plain-text question is all that reaches a 10-K query engine when the agent calls it in the Claude Cookbook's LlamaIndex ReAct notebook, published March 2, 2024. The Python agent, configured with Claude Opus 5.5 (`claude-opus-5-5`), puts that question in an object with exactly one key. Its printed trace looked like this:

```
Action: lyft_10k
Action Input: {"input": "What was Lyft's revenue growth in dollars and percentage in 2021 compared to 2020?"}
```

The key is named `input`, the object is labeled Action Input, and the tool receiving it is a `QueryEngineTool`.